**Where merge rights begin on the MCP ladder**

The right to merge changes in the Model Context Protocol (MCP) project first appears one rung above Member, and it covers the areas that the person owns. The same rung lets its holder take part in releases, join discussions about roadmap and priorities, sponsor others for the role, and be named in the `MAINTAINERS.md` file. People at this level carry operational responsibility for their areas as trusted stewards. In SEP-2148, the MCP Contributor Ladder (Final, dated 2026-01-15), the role is called Maintainer.